# Decision guide: constraining a Claude Code plugin dependency by source type

A version constraint is a semantic-version range, such as `~2.1.0`, that a Claude Code plugin places on a plugin it depends on. What the constraint needs in order to work depends on the dependency's plugin source, the location recorded for it in `marketplace.json`.

| Dependency's source | What to arrange |
| :- | :- |
| `github`, `url`, or `git-subdir` | The plugin's author tags releases in the plugin's own repository. |
| Relative path such as `./plugins/secrets-vault` | The marketplace maintainer tags releases in the marketplace repository. |
| `npm`, `archive`, or `command` | The dependency's `plugin.json` sets a `version`. |

**Git-backed sources.** Constraints resolve against git tags on whichever repository hosts the dependency, and that is the repository the source points at. If other plugins constrain yours, tag your releases there.

**Non-git sources.** Tag-based resolution doesn't apply to `npm`, `archive`, or `command` sources, so your users may receive a version that your range excludes. The range still acts as a check when the plugin loads: an installed version that doesn't satisfy it causes the dependent plugin to be disabled. That check reads `version` from the dependency's `plugin.json`. Confirm the field is set before adding a range, because a manifest with no version fails every constraint.

**Dependencies that users install themselves.** Claude Code never installs a `command`-source dependency on its own, and it never runs a dependency's `headersHelper`. If the dependency uses a `command` source, or its marketplace entry sets `headersHelper`, tell users to install it before they install your plugin.